Hoping to cut costs on a coding assistant inside a game editor, a developer considers two Claude Platform options: the advisor strategy, where the working model consults a second advisor model, and fast mode, which produces output more quickly. Neither one lowers the bill.

In Anthropic's tests on a coding benchmark, the advisor setup cost about 2.1 times the model alone and added about 1.4 extra calls per attempt. The quality gain was small and may be chance. On chart reading, the advisor caused a loss.

Fast mode charges twice the standard token prices for up to 2.5x higher output tokens per second, with no quality cost. It fits if designers complain about waiting; responses with `usage.speed` equal to `"fast"` are priced at fast mode rates.

For savings, the developer should begin with prompt caching and the other earlier levers.